An engineering manager is tired of review notes that call a parser "gnarly". She can't compare two such notes or decide which component gets attention first.

The Claude Security plugin for Claude Code handles this in its Early Reachability Audit, which judges a path's complexity "by measures, not adjectives". For each inventory item it records:

- lines of code reachable on the path
- cyclomatic complexity of the path's functions
- the count of message or record types accepted at the dispatch point
- nesting depth and the count of length or count fields in the formats parsed
- allocation, free and pointer arithmetic sites, in memory-unsafe languages
- state variables written before the boundary (authentication, victim interaction, or a required protocol transition)

An entry reads like "complexity 41 across 212 lines with 9 allocation sites", not "very complex". Where a measure doesn't fit the language or format, the audit records n/a instead of inventing a number.